A request to a path under `/v1/organizations/` is refused while the caller holds `roles/claude.user`: on Claude Models on Google Cloud (Anthropic managed) that role falls short, because organization-level routes require `roles/claude.admin`. For other routes either role will do. A refusal can also mean that nobody enabled `claude.googleapis.com` on the project. These are the first things to examine, since Google can be the party rejecting the call, and the status code that signals it is 403.